Pass-through of unrecognized values is the rule for code that handles the full Compliance API Activity Feed (`GET /v1/compliance/activities`). When an activity carries a `type` that the handler has no case for, the handler should forward it anyway. The same holds one level down, for field values. In a Security posture activity, for example, `control` might be `directory_sync_enabled` and `action` might be `attested`. A handler that knows neither string should still pass the activity along.